A ticketing gateway that serves several agents may want to grant one agent broader access than another. For that, it needs proof of which agent made each MCP call. A self-hosted Claude Managed Agents server can supply it by signing a short-lived JSON Web Token that names the calling agent, and the gateway checks the token using public keys you have published. This mechanism is agent identity. Get the gateway accepting a given agent's tokens before turning on sending for that agent, or its calls can fail.